**`projects/<project>/memory/` and Claude Code's cleanup sweep**

`~/.claude/projects/<project>/memory/` is the auto memory directory, where Claude keeps notes to itself across Claude Code sessions. The cleanup sweep, which deletes session data older than `cleanupPeriodDays`, leaves the memory files in it alone. Claude Code removes the directory itself only when it has stayed empty for the entire retention period. Before v2.1.228, the sweep handled folders inside the memory directory as session data and could delete old files beneath it.